# Troubleshooting: authentication problems between Claude Code and an LLM gateway

**Symptom: requests from developers using a claude.ai login fail with `401`.**

Check whether the gateway filters `anthropic-beta`. With a claude.ai login, Claude Code adds an OAuth capability to that header's comma-separated values. The upstream requires it, and removing it produces `401`. Remove any allowlist and pass the header through verbatim. An allowlist also goes stale, since the values change between Claude Code releases.

Next, confirm that `Authorization` reaches the upstream unchanged. It has to be forwarded when the gateway authenticates to Anthropic through the developer's claude.ai login rather than a key of its own. The same forward-unchanged rule covers `anthropic-version`, `anthropic-workspace-id` for a Claude Platform on AWS upstream, and `X-Amzn-Bedrock-*` headers, such as the Guardrail headers, for an Amazon Bedrock Invoke API upstream.

**Symptom: the gateway doesn't find the credential where it expects it.**

The location depends on how the developer authenticated:

* A gateway credential arrives in `Authorization`, in `x-api-key`, or in both. The credential variable the developer set decides which.
* Under company sign-in, `Authorization` holds the token from that sign-in.
* With a claude.ai login, no gateway credential, and no company sign-in, `Authorization` holds the login's token.

A gateway that reads only one of the two headers can therefore miss a valid credential.

**Symptom: a custom auth header never arrives.**

Headers listed in `ANTHROPIC_CUSTOM_HEADERS` normally show up on Claude Code's API requests. Company sign-in is the exception for two names: Claude Code drops a custom `Authorization` or `x-api-key` header in that case.